**What ID format do the user activity filters expect? Also, someone switched groups mid-month. Does the group filter go by where they are now?**

For `filter[]` on `GET /v1/organizations/analytics/users` (List User Activity, Claude API beta, Claude Enterprise, `read:analytics` key), the values are tagged ids, meaning ids with a type prefix. `project_id` takes `claude_proj_...`, and `user_id` takes `user_...` as it appears in responses. `rbac_group_id`, which identifies a role-based access control group, accepts either the tagged `rbac_group_...` form, as emitted in responses and by the spend-limits API, or a bare group UUID.

The group filter does not go by current membership. It uses time-of-usage attribution, matching users who held the group at any point during each covered UTC day.